**Q: My remote MCP server returns 200 with a `WWW-Authenticate` header, which I assumed would kick off login. Claude never shows a sign-in. Why?**

A: The status code is the problem. Claude's OAuth client begins sign-in only after it receives a `401` response. When a `WWW-Authenticate` header arrives on a `200` response, Claude ignores it, so no sign-in starts. Change your server to answer with `401` when it needs the user to authenticate. This is one of the places where Claude is stricter or more specific than the MCP authorization specification, and it applies in claude.ai, Claude Desktop, Claude mobile, Claude Code, and Cowork alike.